A graduate student in public health is writing a profile of hunger relief in Texas and wants one example with clear figures on need, staffing and output. Montgomery County Food Bank fits, because a Claude customer case study states all three. The food bank is a Claude for Nonprofits customer that supplies food across Montgomery County, Texas, where roughly 120,000 people face food insecurity. In the 12 months before the case study, a staff of 46 and more than 10,000 unique volunteers distributed over 12 million meals. The food reached neighbors through three channels: partner agencies, mobile distributions and pantries. The student should cite these as the case study's figures and tie the meal total to that 12-month period, rather than presenting it as a fixed annual rate.